One Tuesday looks broken on a hotel group's Claude adoption chart: staff clearly exchanged chat messages, yet the count of chat-opened events is zero. The analyst who maintains the chart suspects that her import dropped records.

That zero proves nothing. In the Compliance API Activity Feed, the `claude_*_viewed` activity types, `claude_chat_viewed` among them, follow the loading pattern of each app. A stretch of time can contain chat messages with no `claude_chat_viewed` activity, and this alone does not mean that data is missing. The amount of activity is simply not a test of completeness.

To judge whether the import is whole, she should rely on the paginated traversal, continuing until `has_more` is `false`. She should also rely on the overlap or reconciliation pass that goes with window polling, the pattern that reads the feed in periodic windows bounded by `created_at.gte` and `created_at.lt`.